**`/skills`** is a Claude Code command that shows the skills synced from your Claude account. Run it in a Claude Code session:

```
/skills
```

The synced skills appear under "claude.ai sync." Syncing needs Claude Code v2.1.273 or later and a sign-in with the same Claude account where the skills are enabled. It doesn't happen with API key sign-in or on a cloud provider such as Amazon Bedrock.